**Grader (eval component)**

A grader is the function in an eval that takes an output from the system under test, such as a Claude application, and turns it into a score. It can take several forms. An exact match compares the output with an expected answer. A unit test runs a test against the output. An end-state check inspects what an agent left behind in its environment. An LLM judge uses a language model to assess the output.